DoorDash's early approach to AI coding tools had two stages, as co-founder Andy Fang told Anthropic's Boris Cherny on Office Hours. At first the mindset was to give the tools to people, see who the early adopters were, and see what those people felt was working. After that, the company promoted success cases, whether particular projects or individuals who had done a good job, and got those people to act as advocates within their teams.